Popups Design & Copy - Automations.app, a Claude marketplace plugin, writes the text that goes inside website popups. Its listing names five kinds of copy it produces: headlines, offers, calls to action, signup forms and success messages. This writing sits alongside the plugin's popup design work.